Someone who needs a real .xlsx, .pptx, .docx or PDF file, and not only text in a chat, can ask Claude for one in plain language. Claude writes and executes code during the conversation to build the Excel spreadsheet, PowerPoint presentation, Word document or PDF, and the user then either downloads it from the chat or saves it straight to Google Drive. The capability behind this is called code execution and file creation.